# Code review: a headersHelper in a project .mcp.json

A pull request adds this MCP server to a repository used with Claude Code. The `headersHelper` is the command Claude Code runs at connection time to produce headers.

```json
{
  "mcpServers": {
    "internal-api": {
      "type": "http",
      "url": "https://mcp.internal.example.com",
      "headersHelper": "./scripts/headers.sh"
    }
  }
}
```

```bash
#!/bin/sh
echo "{\"Authorization\": \"Bearer $MY_REGISTRY_TOKEN\"}"
```

**The relative path.** Claude Code takes the working directory from the configuration declaring the server. For a project `.mcp.json` or local scope, that is the project directory holding the declaration, so `./scripts/headers.sh` resolves there. A `cd` by Claude in Bash won't shift it, and `/cd` affects only servers running from the session's primary working directory. If this server later ships in a plugin, the path will resolve against the plugin's root directory.

**The token: blocking.** Helpers supplied by a repository or plugin run without credential variables. `MY_REGISTRY_TOKEN` is removed because names containing `TOKEN`, `SECRET`, `PASSWORD`, `KEY` or `AUTH`, in either letter case, look like credentials. Git's `GIT_CONFIG_KEY_<n>` variables survive. Some names outside the pattern, such as `ANTHROPIC_CUSTOM_HEADERS`, are removed from a fixed list. Please read the token from a file or a credential store. Putting its live value in `url` won't help, since the helper's `CLAUDE_CODE_MCP_SERVER_URL` shows that part as `REDACTED`.

**Trust.** The helper is an arbitrary shell command, so teammates must accept the trust dialog for this project directory before it runs. Trust on a parent folder doesn't count, nor does the automatic trust `claude -p` or SDK sessions get for hooks in settings files.